`bash`, `text_editor`, `memory`, `computer` and `browser` are client-executed tools on the Claude API, even though their schemas come from Anthropic. They cover, in that order, running shell commands, editing files, managing scratchpad memory, controlling a desktop and controlling a browser. Anthropic does not perform these actions. When Claude calls one of the five, the response contains a `tool_use` block, the application's own code executes the action, and the application returns a `tool_result` block.